Where do search options belong in a request to Claude's `/v1/messages` endpoint? A maximum number of uses (`max_uses`), lists of domains, and a `user_location` value are all placed on the definition of the search tool itself. That same definition is what makes searching possible in the first place: the Messages API offers web search to Claude when the request's `tools` includes a `web_search` tool.